**Q: When one browser action fails midway through a turn, I assume best effort applies and I should still try the remaining ones. Right?**

The rule is the opposite: halt. With Claude's browser use tool (`browser_toolset_20260801`), the failed call gets a `tool_result` with `is_error: true` and a text description of what went wrong. Every later block in that turn is skipped, because those calls were planned on the assumption that the earlier actions succeeded. Skipped calls still need answers, each with `is_error: true` and this exact text:

```json
{
  "type": "tool_result",
  "tool_use_id": "toolu_01FkP8rTz6uYh2mNq4LsXw7v",
  "toolset_name": "browser",
  "content": "Not executed: an earlier action in this turn failed.",
  "is_error": true
}
```

If `navigate` fails and `read_page` comes next, only `navigate` carries your own error message; `read_page` carries the halt text.